**When a model starts below its recommended effort level**

Suppose Anthropic's recommended effort level for a model is high, yet in Claude Desktop on third-party (3P) the model starts at medium. One cause is a per-model cap: whenever the recommended level is above the cap, the cap becomes the starting level. An effort level sets how much thinking Claude puts into each response. To see whether a cap is responsible, look for `maxEffort` on that model's entry in the `inferenceModels` list of the configuration.